**Why filtering by a key's ID can show less usage than expected**

Requests authenticated by an API key are sometimes attributed to a user or a service account, not to the key. A filter based on attribution skips those requests when given an `apikey_...` ID, and `api_key_ids[]` is the filter that includes them all. The attribution-based filter is `actor_ids[]`, which also takes `user_...` IDs and `svac_...` service account IDs, on the Claude API's beta Get Token Usage By Dimension endpoint, `GET /v1/organizations/analytics/usage`.

```
actor_ids[]=apikey_...     (attributed to the key itself)
api_key_ids[]=apikey_...   (every request the key authenticated)
```